Naming a container can tell Claude how its contents should read. For an essay-feedback tool that needs continuous text, the prompt can direct Claude to place the prose parts of its reply within `<smoothly_flowing_prose_paragraphs>` tags, whose name carries the description of the desired style. A tag used this way is called an XML format indicator, and it is a recommended formatting control for current Claude models such as Claude Opus 5.6.